Live courier data and field requirements for The Despatch Company's Voila API can be queried directly with scripts that come bundled in a Claude marketplace plugin. The scripts are provided for both Node.js and Python. They ship as part of the Voila API plugin, which also contains endpoint documentation across nine categories, including couriers, labeling and tracking.